**Q: Every Monday I ask Claude for the same pipeline summary, and every morning I ask for briefs on that day's calls. Is there a way to stop repeating myself?**

There are two. You can save the routine as a skill, which is a saved set of instructions for one task, or you can run it on a schedule so the prep is ready before your day starts. A brief for each call and a weekly pipeline summary both suit this treatment. Connect your sales tools and try the work on a real task first, then schedule the routine parts. One caution: scheduled tasks have their own approval mode, and a new one may be set to act without asking. Open each task after you create it and check its mode.